**Q: Our harness for Claude Opus 5.5 no longer edits old turns, and the eval score matches the old one. Can I sign off on score alone?**

Not yet. Validating a preserved-thinking fix on the Claude API takes two results from one run. Run the fixed harness on your test slice with `drop_block`, the setting that drops invalidated thinking blocks instead of failing the request. First, that run must produce zero `prefix_binding_mismatch` entries, which flag thinking whose earlier conversation no longer matches what you sent. Second, its score must sit within noise of the original harness's baseline. Model-check entries, from the separate check on whether the current model can read a block, are counted apart and don't spoil that zero.